Claude Code separates two kinds of cache re-processing in its status line data. A cache rebuild after a compaction, or after old tool results were cleared, is tallied in `prompt_cache.expected_rebuilds`. A request with neither explanation, which re-processed over 5% and no fewer than 2,000 tokens of what it could have read from cache, is tallied in `prompt_cache.misses`. These counters require Claude Code v2.1.251 or later.